Claude Platform's Pricing page is where the full price list is published, and its URL is https://platform.claude.com/docs/en/about-claude/pricing. Base prices for Claude models are quoted per million tokens, abbreviated MTok, with input and output priced separately. Claude Mythos 5 costs $10 / MTok for input and $50 / MTok for output, while Claude Sonnet 5.6 costs $2 and $10. Figures like these cover individual models; the Pricing page is the complete list.